A run of thirty motor mount versions stopped partway through, and the engineer wants to start it again. His document controller fears ending up with two files for each version already made.

The design-space-explore skill in Anthropic's Claude for Manufacturing plugin makes variant generation idempotent, meaning that repeating it does not create duplicates. Before creating a CAD variant, Claude is told to look for an existing document with the same name and the same parameter values. Such a document may be left by a partial batch, a re-run or a call that executed twice. If one exists, Claude reuses it and records it in the manifest, the run's list of variants, as `reused_existing` with its reference. A second copy is never to be created, because two documents for one variant leave a manifest that cannot say which is authoritative.